Something Claude learns in a public Slack channel may shape its answers in other channels of the same workspace, while what it notes in a private channel stays confined to that channel's store and is never read elsewhere. The sharing comes from workspace notes, which Claude can save from public channels in addition to the notes it holds per channel. This is how memory is organized in Claude Tag, Anthropic's Claude app for Slack channels.